# Decision guide: which access control fits, as of Claude Code 2.1.352

The Claude Code 2.1.352 changelog lists several controls over what Claude may do or reach. The right one depends on what needs limiting or opening.

**You want to stop or question an MCP tool call based on one parameter.** Write a deny or ask rule on that parameter in a settings file. Since 2.1.352, a rule such as `mcp__github__create_pull_request(repo:acme*)` is supported there.

**A sandboxed command on macOS needs a service on localhost.** Use `sandbox.network.allowLocalPorts`, which opens connections to specific localhost ports.

**A Node script in the sandbox can't reach a host you already allowed.** On macOS and Linux, when Node's `fetch` or `https` fails this way, Claude is told to retry with `NODE_USE_ENV_PROXY=1`, and sandbox auto-allow now accepts that variable.

**You rely on an ask rule for recursive deletes in auto mode.** Expect a block before the prompt. Where you can allow a blocked command, auto mode now blocks a recursive delete that its safety check flags, even if an ask rule covers it. The rule's prompt opens once you allow a retry.

**Claude Tag should reach only part of a site.** Admins can add path patterns to the allowed domains in access bundles, which permits only some paths on a domain. The other Claude Tag addition in this release controls effort and not access: in Slack, a mention with `!effort xhigh`, or `!effort` and another level, sets how hard Claude works in that thread.